A ticketing system at an airline already posts every budget decision to the employee's ticket, with a note from the manager. Its developer is adding decisions about Claude allowances and wants the ticket to be the only message the employee gets.

The Spend Limits API for Claude Enterprise has a switch for this. By default, Anthropic emails the member when their spend limit increase request is approved or denied. Passing `suppress_notification: true` on the approve or deny call suppresses that email, which suits a case where the organization's own system notifies the member. It applies to both endpoints:

```text
POST /v1/organizations/spend_limit_increase_requests/{id}/approve
POST /v1/organizations/spend_limit_increase_requests/{id}/deny
```

The developer should pass it on each decision that the ticketing system announces. A call that omits it gets the default email. Both calls need an Enterprise Admin API key with `write:spend_limits`.